A handful of very slow tasks can remain in a Claude API application even after the typical task and the 90th percentile have improved through lower effort, another model or thinking off. Those levers place no bound on the slowest tasks, measured as p99. Start by finding out why these tasks are slow, because the cause determines the choice among the levers that do bound them: limits, retries and hedges.